A developer who wants to run agent sessions through the Claude API, Amazon Bedrock, Claude Platform on AWS, or Claude Models on Google Cloud (Anthropic managed) can use Claude Managed Agents on any of them. Support is at the beta stage on all four platforms. The beta header value that identifies this feature is:

```
managed-agents-2026-04-01
```